**Finding which workspaces a telemetry destination has**

An organization that wants to see the workspaces of a given telemetry destination queries GET /v1/organizations/telemetry_destinations/{destination_id}/workspaces. Each entry in the result is an `anthropic.TelemetryDestinationWorkspace`, and the entries come wrapped in a `pagination.PageCursor` page. Anthropic's Go SDK reaches this endpoint through the nested `Workspaces` service under the telemetry destinations service, with the method `client.Organization.TelemetryDestinations.Workspaces.List`.

```go
client.Organization.TelemetryDestinations.Workspaces.List(ctx context.Context, destinationID string, query anthropic.OrganizationTelemetryDestinationWorkspaceListParams) (*pagination.PageCursor[anthropic.TelemetryDestinationWorkspace], error)
```